**Q: Honestly, I ask some pretty basic questions in Claude Academy. Can my admin read them in a report or export?**

Organization reports in Claude Academy don't show what users asked Claude, and that includes the CSV download. The reports show your admins these details:

- The courses you enrolled in and your status in each
- Your email address or Claude account ID
- The dates you enrolled, finished, and earned a badge

An admin can therefore see from a report that you finished a particular course and when you earned its badge, but not the questions you put to Claude along the way.